The Community Funding NZ database, which All Too Human offers through a plugin in the Claude marketplace, covers five kinds of New Zealand community grant funder. These are councils, community trusts, gaming trusts, foundations and government programmes. Together they make up the more than 380 funders that an AI can search through the plugin.